Model support for message threads, the beta Claude Messages API feature that keeps a conversation on the server briefly, covers twenty model IDs:

- Fable: `claude-fable-5-2`, `claude-fable-5-1`, `claude-fable-5`
- Mythos: `claude-mythos-5-2`, `claude-mythos-5-1`, `claude-mythos-5`, `claude-mythos-preview`
- Opus: `claude-opus-5-6`, `claude-opus-5-5`, `claude-opus-5`, `claude-opus-4-8`, `claude-opus-4-7`, `claude-opus-4-6`, `claude-opus-4-5-20251101`
- Sonnet: `claude-sonnet-5-6`, `claude-sonnet-5-5`, `claude-sonnet-5`, `claude-sonnet-4-6`
- Haiku: `claude-haiku-5-5`, `claude-haiku-4-5-20251001`

With any of these, later turns can send just the new messages and the previous response `id`.